# How to connect an application to Claude Platform on AWS

Claude Platform on AWS is the Anthropic-operated Claude API platform accessed through an AWS account. Connecting to it comes down to four choices.

**1. Target the right endpoint.** The API surface is the Claude API, with paths of the form `/v1/{endpoint}`. The base URL takes an AWS region:

```
aws-external-anthropic.{region}.api.aws
```

The Amazon Bedrock hosts, `bedrock-mantle.{region}.api.aws` and `bedrock-runtime.{region}.amazonaws.com`, belong to a different product.

**2. Pick a credential.** Requests authenticate either with AWS IAM, using SigV4 (AWS's request-signing method), or with a Claude Platform on AWS API key. An Amazon Bedrock API key is the key type for Bedrock, which also accepts IAM with SigV4.

**3. Use the matching SDK client.** The client is in beta. It is called `AnthropicAWS`, with these language-specific names:

| Language | Client |
| --- | --- |
| TypeScript | `AnthropicAws` |
| C# | `AnthropicAwsClient` |
| Go | `anthropicaws.NewClient()` |
| Java | `AwsBackend` |
| PHP | `Anthropic\Aws\Client` |
| Ruby | `Anthropic::AWSClient` |
| Rust | `aws::Client` |

`AnthropicBedrockMantle` serves Bedrock's `bedrock-mantle` endpoint, and `AnthropicBedrock` or the Bedrock SDK serves `bedrock-runtime`.

**4. Decide on network path and geography.** An application inside a VPC (virtual private cloud) can reach the Claude Platform on AWS endpoint over AWS PrivateLink, which is supported. To keep inference in a specific geography, include the `inference_geo` parameter. It is set for each request, so every call that needs the pin must carry it.